**Every blog post and email in my team lands on my desk before it ships, and I've become the bottleneck. Can the Kowalah plugin help with that?**

That situation is what the `content-production` skill addresses. In the Kowalah plugin's Claude marketplace listing, its description starts from the team leader's question: "How do we get more good content out without it all going through me?" The skill helps run, improve or set up the path that content takes through a team, from brief to draft, then review, approval, publishing, reuse and measurement.